After a long afternoon pairing with an agent on a log-parsing job, Dmitri, a site reliability engineer, has a transcript of a session that ended well. He wants to reuse it but doesn't know which parts are worth keeping.

Turning the session into an Agent Skill (instructions in a `SKILL.md` file that an agent loads on activation) means extracting the reusable pattern. Four things in the transcript deserve his attention:

- **Steps that worked:** the sequence of actions that led to success.
- **Corrections he made:** moments where he steered the agent, such as "use library X instead of Y" or "check for edge case Z".
- **Input and output formats:** what the log data looked like going in and coming out.
- **Context he provided:** project-specific facts, conventions or constraints the agent didn't already know.